Samuel is porting an invoice-processing agent from TypeScript to Python. Its containers are redeployed often, so conversations have to be saved outside them, and he can't find where the Python version takes the storage adapter.

In the Python Claude Agent SDK, the adapter is a `SessionStore`, an object with async `append` and `load` methods that mirrors session transcripts to an external backend. Setting `session_store` in `ClaudeAgentOptions` runs `query()` against it:

```python
options = ClaudeAgentOptions(session_store=store)
```

Here `store` is Samuel's adapter instance. One piece of his TypeScript code won't carry over: `startup()`, which accepts a `sessionStore` option in TypeScript, has no Python equivalent. He must also leave `enable_file_checkpointing` off, because the SDK throws at startup when file checkpointing is combined with a store.